Which Claude Tag fields can still be null once `include_inherited` is applied depends on the field. `reply_mode` has a value only if the channel itself stores one. For `instructions`, `model` and `environment_id`, null appears when none of the settings levels sets them. Two fields always have a value: `enabled` and `guest_policy`. All six fields belong to `BetaClaudeTagSettings` in the beta Claude Tag API.